Covered Models such as Claude Opus 5.6 can run under Zero Data Retention (ZDR) on Claude Platform on AWS only for organizations that qualify, and the Anthropic account representative can confirm whether one does. An organization that does not qualify has two paths. It can leave workloads that need ZDR on a model free of the 30-day retention requirement, or it can look at the other ways to use a Covered Model.